During code review of a law-school library's usage tool, a function named `fetchLater` raises a question. It passes `after_id`, and it moves forward in time for chats but backward in time for the event log.

Nothing is broken in the Compliance API; the function's name assumes too much. In cursor pagination, `after_id` means "the next page in result order" and `before_id` means "the previous page". Whether next is earlier or later depends on how the endpoint sorts.

Activities in the Activity Feed sort newest first, so passing `last_id` as `after_id` reaches older activities. Chats and chat messages take the same `after_id` and `before_id` parameters, returned as `first_id` and `last_id`, but sort oldest first. Renaming the function `fetchNextPage` and recording each endpoint's sort order separately describes what the code really does.